**Q: The deal team wants a first read fast. I heard the claude-for-legal M&A diligence reference has a short list of about six columns for that situation. True?**

True, and the number is exactly 6. The file `references/ma-diligence-columns.md`, in the tabular-review skill of the corporate-legal plugin, says that for a time-pressured initial screen these 6 columns "answer 80% of the early deal questions": counterparty, effective_date, term, change_of_control, assignment and termination_for_convenience. The 80% figure is the file's own claim.

Together they show who the other party is, when the agreement took effect, its initial term, how it treats a change of control of the target, whether the target can assign it and who can terminate without cause. The file advises running those first and expanding the "M&A Diligence — Standard" schema once the deal team has prioritized.